**`autoModeClassifierModel` with `inferenceModels`**

`autoModeClassifierModel` names the model for the built-in Auto mode safety check in Claude Desktop on 3P. This configuration sets Claude Sonnet 4.6:

```json
{
  "inferenceModels": ["claude-sonnet-5", "claude-sonnet-4-6"],
  "autoModeClassifierModel": "claude-sonnet-4-6"
}
```

Replace the IDs with your provider's. If you set `inferenceModels`, also list the classifier model's ID there and in any permission policy that sets the model list. A model that isn't listed doesn't take effect.